**Q: We maintain old COBOL systems. Is agentic coding expected to reach languages like that?**

Anthropic predicts that it will. Trend 5 of its 2026 Agentic Coding Trends Report, "Agentic coding expands to new surfaces and users," forecasts that language barriers will disappear as support expands to less-common and legacy languages. The report names COBOL and Fortran specifically, along with domain-specific languages. It expects two results from this wider support: maintenance of legacy systems becomes possible with these tools, and adoption barriers for specialized use cases are removed. This is part of a broader claim that in 2026 agentic coding is poised to reach contexts and use cases that traditional development tools could not.